The bash tool that Anthropic provides for the Claude API is meant for cases where Claude needs to execute shell commands. It is a client-side tool: Anthropic defines it, but it does not run on Anthropic infrastructure. Claude emits a command, and the developer's harness (the application code that handles tool calls) executes that command. Anthropic provides a reference implementation of the bash tool.